Three lawyers who met at a conference, one from Sydney, one from Singapore and one from Toronto, ask whether a drafting tool for AI usage policies has anything local to draw on. The policy-starter skill of the ai-governance-legal plugin, in Anthropic's claude-for-legal repository, names model policy sources for each country so that Claude does not default to US material.

For Australia it lists the Law Council of Australia AI guidelines, OAIC AI guidance, state law society guidance and the Australian AI Ethics Framework. For Singapore it lists the PDPC Model AI Governance Framework, MinLaw guidance and, for financial services, the MAS AI fairness principles. For Canada it lists Law Society of Ontario/BC/Alberta AI guidance, OPC AI guidance and the TBS Directive on Automated Decision-Making. Claude selects among them from the regulatory footprint in the team's practice profile.